**`screenshot`, `cursor_position` and `mouse_move`**

`screenshot`, `cursor_position` and `mouse_move` are member tools (individual actions) of the Claude API computer use toolset `computer_toolset_20260801`. `screenshot` has an empty input, `{}`, and returns an image of the full display. `cursor_position` also takes `{}` and reports the cursor's current `[x, y]` as text. `mouse_move` takes `coordinate: [x, y]` and moves the cursor without clicking, for example to hover. A position request looks like this:

```json
{
  "type": "tool_use",
  "id": "toolu_01Ekh3vqB6yTs2mNc4Rw8pLd",
  "name": "cursor_position",
  "toolset_name": "computer",
  "input": {}
}
```